**Q: I'm new to agent security and keep worrying about prompt injection. Does the Claude on Google Cloud webinar mention anything that guards against attacks while an agent is running?**

It does. The description of "Claude on Google Cloud: Monitoring and Securing Agents at Scale", a webinar from Anthropic and Google Cloud, names Model Armor for this. It says Model Armor is designed to detect and block three threats at runtime, meaning while the agent is operating: prompt injection, tool poisoning, and data leakage.

The wording is "designed to detect and block", which states what Model Armor is built for. How it does this is one of three topics the session says it will teach. The other two are scoped agent identities with policy enforcement, and the Claude Agent SDK's telemetry, hooks and permission layers.